Twenty-four hours is how long a client has to page through a local session transcript with one chain of cursors in the Claude Platform Compliance API. The clock starts when the walk, meaning a single pass over the pages, begins. Inside that window a token is still valid only for the same session and the same sort `order` that produced it. Both rules govern the `page` cursor on `GET /v1/compliance/apps/sessions/local/{session_id}/messages`, where local means that the session runs on a user's machine.